**After my admin session I ran `ant profile activate default`. That wipes the admin token from my machine, doesn't it?**

It doesn't. In Anthropic's `ant` CLI, activating another profile only changes which profile is used by commands that name none. The profile that you signed in under for admin work keeps its credential on disk. You can leave it there if you'll want it for your next admin session. If you won't, log that profile out by name:

```bash
ant auth logout --profile admin
```

Replace `admin` with whatever you called the profile. The command does two things: it revokes that profile's tokens on the server, and it deletes the stored credential.